**My agent in one of the Claude Agent SDK workshop breakouts gave a confident answer that turned out wrong. Is the scenario broken?**

Probably not. Several breakouts in anthropics/agent-sdk-workshop, the workshop for the Python Claude Agent SDK, contain a case made tricky on purpose so that careful prompting pays off. Examples are T-1050 in customer-support, account A-2201 in account-intelligence, and the checkout incident in sre-agent.

The reasoning is that getting an agent to produce some answer is trivial. The interesting work is getting the correct answer when the obvious move is wrong. If you hit one of these cases, revise your prompt, for example by telling the agent to verify facts before it acts, and run it again.